`client.beta.organization.retrieve()` returns organization info in the Claude Admin API's Python SDK. Unlike members or workspaces, this call has no sub-resource accessor in the middle: `retrieve()` hangs directly off `client.beta.organization`. It maps to `GET /v1/organizations/me`. The `ant` CLI follows the same shape, with `ant beta:organization retrieve` carrying no colon-joined suffix. The Go SDK names the call `Organization.Get(ctx)`.

```python
org = client.beta.organization.retrieve()
```